**Worked example: getting an agreement signed with DocuSeal through Claude**

Suppose that Priya, an office manager, has a vendor agreement as a PDF and needs two people to sign it. She uses DocuSeal, a plugin from the Claude marketplace for signing, sending and managing documents. The steps below follow what the plugin's listing says it can do.

1. **Look for an existing template.** A template is the signable form that gets sent out. DocuSeal can search existing templates by name, so Priya asks Claude whether one called "Vendor agreement" is already there.
2. **Create one from the PDF.** The search finds nothing, so she uploads the new PDF. DocuSeal turns uploaded PDFs into signable forms, and the fields are auto-detected.
3. **Send it for signing.** The plugin can send documents to multiple signers via email. Priya gives Claude the email addresses of both signers.
4. **Check the status.** Later she wants to know where things stand. DocuSeal searches submissions, both signed and pending, by any of three things: the submitter's name, an email address, or the template. Priya can ask about one signer by name, or ask for the submissions tied to the "Vendor agreement" template.

The four steps cover the three jobs that DocuSeal's listing promises through Claude: creating document templates, sending them for signing, and tracking submission status.